Capping a single wait at 600 seconds takes two steps with async tools on the Claude Messages API, the feature that lets an application send a slow tool's result later. First, the request has to state the limit so that the API can pass it to Claude. Second, the application has to stop waiting at that point itself, because the API measures no timeout. The limit is stated as `max_wait_seconds` on the `wait_20261101` tool, an entry in the same `tools` list as your custom tools:

```json
{"type": "wait_20261101", "name": "wait", "max_wait_seconds": 600}
```